**Q: If old tool output gets wiped from my Claude API agent's history, won't it forget that it ever ran those tools? That worries me.**

The record of the call stays. Tool-result clearing (`clear_tool_uses_20250919`, beta header `context-management-2025-06-27`) is a sub-transcript operation, meaning it edits only part of the history. It walks the message list and swaps old `tool_result` content blocks for a short placeholder. User messages, assistant reasoning and the `tool_use` blocks that record each call are left untouched, so the model still knows it made the call. Only the bulky payload, such as the text of a file it read, is gone. Compaction differs here, since it flattens the entire transcript into a summary.